**Q: I'm writing the server side of MCP argument completion. Can I reply with just a list of suggestions, or does it need a wrapper?**

It needs a wrapper. In the Model Context Protocol (MCP) schema version 2026-07-28, a server's successful reply to a `completion/complete` request is a `CompleteResultResponse`, and its three fields are all required:

```ts
interface CompleteResultResponse {
  jsonrpc: "2.0";
  id: RequestId;
  result: CompleteResult;
}
```

The `jsonrpc` field is the literal `"2.0"`, `id` is a `RequestId`, and `result` is a `CompleteResult`. Your suggestions go inside that result, in `completion.values`, which must not exceed 100 items. The type narrows the general `JSONRPCResultResponse` and covers success only; errors use `JSONRPCErrorResponse`.